**I packaged my Claude Code setup as a plugin and now every hook fires twice. What did I break?**

Most likely your original hooks are still in place. When you package a plugin, hooks are the one piece that has to leave `settings.json`: you copy the `hooks` object into the plugin's `hooks/hooks.json`. A plugin's components run alongside your own configuration and hooks stack, so while both copies exist, each hook runs twice.

The fix is cleanup. Once you have confirmed that the plugin works, take the `hooks` object out of `settings.json` and delete the originals you copied from your `.claude` directory.